At the top of his job launcher, the developer of a vinyl-record cataloging agent has hard-coded the queue's identifier and credential, duplicating what the server already holds.

The copies are unnecessary with the `ant` CLI worker for a `self_hosted` environment in Claude Managed Agents (beta). He sets two variables on the worker host. `ANTHROPIC_ENVIRONMENT_ID` names the environment whose queue the worker serves, and `ANTHROPIC_ENVIRONMENT_KEY` authenticates the worker to that queue. The poller then passes both to the `--on-work` script, the script that it calls for each claimed work item.

```bash
export ANTHROPIC_ENVIRONMENT_ID="..."
export ANTHROPIC_ENVIRONMENT_KEY="..."
ant beta:worker poll --on-work ./launch.sh
```

The flags `--environment-id` and `--environment-key` supply the same two values on the command line and also read from those variables.